Amara runs a custom deployment whose model holds 400,000 tokens of conversation. Claude Code assumes another size for that model ID, so she has been restarting sessions by hand to stay safe.

The environment variable `CLAUDE_CODE_MAX_CONTEXT_TOKENS` states the context window Claude Code should assume on an LLM gateway or other custom deployment. She sets it, in tokens, in the environment that launches Claude Code:

```bash
export CLAUDE_CODE_MAX_CONTEXT_TOKENS=400000
```

Its effect depends on the ID. For an unrecognized ID without `[1m]`, it works alone (IDs like `claude-sonnet-latest` need v2.1.324 or later). For an unrecognized ID containing `[1m]`, a value below 1M also needs `CLAUDE_CODE_DISABLE_1M_CONTEXT=1`. For an ID that resolves to a model Claude Code recognizes, it needs `DISABLE_COMPACT`, which turns off all compaction. Amara should work out which group her ID belongs to first.